**Worked example: transferring cell type labels with scANVI**

Suppose a researcher has a new single-cell dataset, `adata_query`, and wants cell type labels from a saved reference model. The code comes from `scarches_mapping.md`, a file in the scvi-tools skill of the bio-research plugin in Anthropic's knowledge-work-plugins GitHub repository. That file explains how scArches maps query data onto pre-trained reference models without retraining from scratch.

One condition applies first: the reference has to be a scANVI model trained with labels. The researcher loads it, prepares the query and fine-tunes a query model.

```python
reference_scanvi = scvi.model.SCANVI.load("scanvi_reference/")

adata_query.layers["counts"] = adata_query.X.copy()
adata_query = adata_query[:, reference_scanvi.adata.var_names].copy()

scvi.model.SCANVI.prepare_query_anndata(adata_query, reference_scanvi)
query_scanvi = scvi.model.SCANVI.load_query_data(adata_query, reference_scanvi)
query_scanvi.train(max_epochs=100, plan_kwargs={"weight_decay": 0.0})
```

Predictions come next. Calling `predict()` gives a cell type label for each cell, and `predict(soft=True)` gives probabilities. The maximum of each row becomes that cell's confidence score.

```python
adata_query.obs["predicted_cell_type"] = query_scanvi.predict()
soft_predictions = query_scanvi.predict(soft=True)
adata_query.obs["prediction_confidence"] = soft_predictions.max(axis=1)
adata_query.obsm["X_scANVI"] = query_scanvi.get_latent_representation()
```

To evaluate the result, the guide looks at the distribution of predicted types and the mean confidence, and it applies two thresholds.

```python
print(adata_query.obs['predicted_cell_type'].value_counts())
print(adata_query.obs['prediction_confidence'].mean())
print((adata_query.obs['prediction_confidence'] < 0.5).sum())
high_conf = adata_query[adata_query.obs['prediction_confidence'] >= 0.7].copy()
```

Cells below 0.5 are counted as low confidence, and only cells at 0.7 or above enter `high_conf`. A cell scoring 0.6 would therefore fall in neither group.